A server that won't start because a session size limit is set, sessions that break after a redeploy, and a required cluster version all belong to one rollback target in self-hosted Claude Managed Agents: 0.16.x or earlier. The settings that block startup are `limits.max_event_read_bytes` and `limits.max_model_request_bytes`. The sessions at risk are those served by the new release, which can fail, end, or lose `/workspace` files. Sandboxes on Google Kubernetes Engine need a cluster that remains on GKE 1.35, under either rollback method.